**Two path shapes in the Compliance API directory**

Some Compliance API directory URLs name an organization and some do not. Roles are defined on a single organization, so List Compliance Roles puts the organization's UUID in the path: `GET /v1/compliance/organizations/{org_uuid}/roles`. Its companion, Get Compliance Role, returns one role by ID. Both need the `read:compliance_org_data` scope on the Compliance Access Key.

Saved instructions follow the per-organization shape too. `GET /v1/compliance/organizations/{org_uuid}/user_preferences` returns what the current members of that organization saved as instructions for Claude. The endpoint is in beta and limited to Claude Enterprise organizations. It requires `read:compliance_user_data`, and a key lacking that scope receives 403 Forbidden.

Groups break the pattern, because the group list has no organization UUID in its URL. Enumeration takes two steps: list the groups, then request the members of each `rbac_group_...` ID that came back.

```bash
curl --fail-with-body -sS -G \
  "https://api.anthropic.com/v1/compliance/groups" \
  -H "x-api-key: $ANTHROPIC_COMPLIANCE_ACCESS_KEY" \
  -H "anthropic-version: 2026-10-21"

curl --fail-with-body -sS -G \
  "https://api.anthropic.com/v1/compliance/groups/rbac_group_01P9qRsTuVwXyZa2BcDeFgHjK/members" \
  -H "x-api-key: $ANTHROPIC_COMPLIANCE_ACCESS_KEY" \
  -H "anthropic-version: 2026-10-21"
```

Path shape does not predict scope. The two calls above share the `/v1/compliance/groups` prefix but need different scopes: List Compliance Groups and Get Compliance Group use `read:compliance_org_data`, while List Compliance Group Members uses `read:compliance_user_data`. A key meant to run both steps is created with both scopes.

| Call | Organization UUID in path | Scope |
| --- | --- | --- |
| List roles | Yes | `read:compliance_org_data` |
| User preferences (beta) | Yes | `read:compliance_user_data` |
| List groups | No | `read:compliance_org_data` |
| List group members | No | `read:compliance_user_data` |